**Which Claude Fable version Priority Tier covers**

Priority Tier, which an organization uses under a commitment, does not extend to Claude Fable 5.2 (`claude-fable-5-2`). Claude Fable 5 (`claude-fable-5`) is supported on it. The two versions therefore differ on capacity even though their API surface, context window and tokenizer match. If your organization holds a Priority Tier commitment and is migrating from Claude Fable 5, plan capacity for Claude Fable 5.2 separately.